**Test plan for `followSession`, the event loop beside the Managed Agents session tool runner**

*Scope:* a TypeScript service using Claude Managed Agents (beta). The SDK's session tool runner executes allowed custom tool calls, and our function `followSession` sends the `user.message` and follows the event stream.

```typescript
async function runTools() {
  for await (const call of runner) if (call.isError) console.error(`${call.name} failed`);
}
const stop = new AbortController();
try {
  await Promise.all([runTools(), followSession(stop.signal).finally(() => runner.abort())]);
} finally {
  stop.abort();
}
```

Because `.finally(() => runner.abort())` shuts the runner down as soon as `followSession` returns, an early return also ends tool execution. Most cases below therefore probe when the function returns.

| # | Simulated input | Expected behavior |
|---|---|---|
| 1 | The SSE stream throws mid-turn | Reconnects and does not return |
| 2 | The stream closes without an error before any turn-ending status | Reconnects and does not return |
| 3 | `session.status_idle` with `stop_reason.type` of `requires_action` | Keeps streaming |
| 4 | `session.status_idle` with any other stop reason type | Returns, and the runner is aborted |
| 5 | `session.status_terminated` | Returns, and the runner is aborted |
| 6 | `agent.message` with text and non-text blocks | Writes `block.text` to stdout only for blocks where `block.type === "text"` |
| 7 | The runner yields a call with `isError` true | `runTools()` logs `call.name` |
| 8 | Either task rejects | `stop.abort()` runs in the `finally` block |

Case 2 is easy to miss because nothing looks wrong: the `for await` simply ends. Case 6 belongs in this plan because the runner does not display the agent's messages, which leaves printing to `followSession`. For case 8, also assert that `followSession` passed `stop.signal` to its requests, since the controller exists to be used by them.